A university student plans to take part in the anthropics/claude-code-playground project on GitHub, a collection of Claude Code setups, skills and demos from Anthropic DevRel. Before posting anything, she wants to know whether there are rules about behaviour, and whether they cover someone like her who does not work at Anthropic.

They do. CONTRIBUTING.md states that "Everyone taking part in this project is expected to follow the Code of Conduct", and the word "everyone" draws no line between staff and outsiders. The Code of Conduct is kept in the file `CODE_OF_CONDUCT.md`, which CONTRIBUTING.md links to. That file is the one for her to read. It is a separate document from `CLA.md`, the Contributor License Agreement that contributors are asked to sign on pull requests.